**Shutting off a Claude API key from the command line**

Permanently disabling a Claude API key from a terminal needs no JSON payload: the key's ID travels in the URL and the body stays empty. The credential goes in the `Authorization` header after the word `Bearer`.

```bash
curl https://api.anthropic.com/v1/organizations/api_keys/$API_KEY_ID/revoke \
    -X POST \
    -H 'Content-Length: 0' \
    -H 'anthropic-version: 2026-10-21' \
    -H "Authorization: Bearer $ANTHROPIC_API_KEY"
```

If a 5xx error comes back, run the command again, since the key might still work. This is the curl form of Revoke API Key, a beta organization endpoint.